Subtitle files in a video-editing app usually save without trouble, but on long films the last caption sometimes ends mid-sentence and the handler throws an exception. The app's `save_subtitles` tool has `eager_input_streaming` set to `true`, which turns on fine-grained tool streaming on the Claude API.

Two causes are possible. The API does not validate input streamed this way, so it can be partial or invalid JSON. A response that ends with stop reason `max_tokens` can also cut a parameter off midway.

The client needs three things: accumulate the fragments, guard the parse, and be able to return unparseable input to Claude. In Python, with the joined fragments in `input_json`:

```python
import json

try:
    tool_input = json.loads(input_json)
except json.JSONDecodeError:
    tool_input = None  # unparseable: do not run the tool
```

After a `max_tokens` stop, retry with a higher `max_tokens` or repair the partial input.